**Bundled files in an Agent Skill are just passive reference text, right? All the logic has to sit in `SKILL.md`?**

No. A bundled file can tell Claude to run a script and then choose a path based on the result. The `forms.md` file in Anthropic's example PDF Skill begins by having Claude check whether the PDF has fillable form fields, running this from the file's directory:

```bash
python scripts/check_fillable_fields <file.pdf>
```

Depending on the outcome, Claude goes to either the "Fillable fields" or the "Non-fillable fields" instructions. The fillable branch then calls a second script, also from that directory:

```bash
python scripts/extract_form_field_info.py <input.pdf> <fields.json>
```

`SKILL.md` only needs to send Claude to `forms.md` when a form must be filled out.